Although `POST /v1/organizations/users/{user_id}/sign_out` is called with one Claude Enterprise organization's Admin API key, most of what this beta endpoint ends is account-wide. Sign-in sessions, trusted devices (those registered as trusted for sensitive actions), and push-notification registrations are attached to the person's Claude account. They therefore end for the person's other organizations too, and for any individual plan. The single part confined to the calling organization is OAuth tokens.